**Q: Building on the Claude Code SDK. When did it become possible to confirm a tool call from my own code?**

That capability is the `canUseTool` callback, which added tool confirmation support to the SDK in Claude Code 1.0.59 (July 23, 2025). The release notes for 1.0.68 (August 4, 2025) listed `canUseTool` callback support for tool confirmation again, but 1.0.59 is the earlier mention.

Two other SDK additions carry the same July 23 date. Version 1.0.59 also allowed specifying env, the environment, for the spawned process. Version 1.0.55 added the ability to capture error logging. Several versions shipped that day, so compare version numbers instead of dates: error log capture started at 1.0.55, while `canUseTool` and env started at 1.0.59.